**Questions and answers: why Datadog needed a runtime for its agents**

These answers draw on the July 21, 2026 claude.com article about Datadog, Claude Code and Temper.

**What were Datadog's engineers doing with Claude Code?**
Their work fell into four categories. Targeted changes covered bug fixes, performance optimizations and bridges to existing services. Large refactors came next. Replacing large parts meant new sharding algorithms and autoscaling redesigns. Building entire systems included replacing MongoDB with Postgres, BYOC control planes, and ingestion pipelines made from scratch.

**Did the work stay equally easy to check?**
No. Across these categories Datadog saw it become both more complex to generate and more ambiguous to verify.

**What happened when sessions got longer?**
With approaches like Claude Managed Agents, sessions sometimes ran for days. Every agent came up with its own tools, its own glue code and its own conventions. That made the agents significantly more useful, but humans had to close the gap between agent execution and tools designed for people.

**Where did the problem become clear?**
It showed in Helix, the Kafka-comparable streaming service that Claude Code mostly built. Sesh Nalla, Datadog's VP of engineering, says, "The bottleneck moved again where agents could build large parts of the system…but then humans still have to coordinate to ship the work to production through tools and mechanisms built for humans."

**What did Datadog conclude?**
It needed a way for agents to build their own tools in a verified, policy-driven runtime environment. That runtime was Temper.